**Outputs: where important agent artifacts belong**

Outputs are the place for a Claude Managed Agents (beta) agent to write artifacts that a workflow relies on. The reason is sandbox expiry. Once 30 days have passed since a sandbox was created, its files, installed tools and other state can't be recovered, and resuming the session gives the agent a fresh sandbox. Ask the agent to write anything important to outputs while the 30-day window is still open.